Suppose an application needs a lookup tool to run before Claude Opus 5.6 answers. The place to say so is the prompt, where the developer asks for that tool call in words. No request setting can force it, since Claude Opus 5.6 can reject with a 400 error any tool choice type other than `auto` (the default) or `none`. The Messages API field that holds the type is `tool_choice`, which the Java and PHP SDKs name `toolChoice` and the C# and Go SDKs name `ToolChoice`.